An agency director oversees thirty clients and wants a single overview that shows which ones need attention. One of her account managers, meanwhile, needs to dig deeply into a single restaurant client's results over several steps.

The Windsor.ai for Social Ads plugin for Claude includes two agents, one for each scale of work. `portfolio-analyst` runs the same Windsor.ai review across many accounts at once, meaning every client of an agency, or every brand, site, location or market of one business. It returns one row per client or brand with flags, which is the overview the director wants. `social-ads-analyst` is a paid social analyst for one business or one client, intended for multi-step performance work across that business's Meta Ads, TikTok Ads, LinkedIn Ads, Pinterest Ads and Snapchat Ads accounts. That one suits the account manager's restaurant project.